`clear_tool_results_above_tokens` is a config field in anthropics/commerce-agents that turns on the API's server-side context editing for long sessions on the Claude 5.5 models. Once a request passes that many input tokens, the server clears the oldest tool results from its own copy of the conversation before the model reads it. It keeps the most recent three, which is the API's default. The stored history, its signed thinking blocks and the gates' session state stay untouched. A call on which the server cleared something logs one more line with the counts.